**Default for `run_in_background` on the `Agent` tool (Python Agent SDK)**

`run_in_background` is an optional boolean input of Claude Code's `Agent` tool, and its default depends on who calls. If Claude omits it in a call from your main agent, the new agent runs in the background and the result has `status: "async_launched"`. If a subagent makes the call, that subagent waits for the new agent, unless the new agent's definition sets `background` to `True`, in which case it runs in the background. Subagents wait by default from Python Agent SDK v0.2.169 onward.